An event-planning firm retires the Slack workspace it used for a finished conference. The administrator tries to disconnect it in claude.ai and is refused, and the developer who maintains the Claude Tag API scripts finds no endpoint for it either.

Claude Tag read-only mode, the organization setting that limits manual changes, refuses workspace disconnection, and the API cannot make that change. For changes like this, an organization owner has to turn off **API / Terraform read-only mode** on the **Advanced** tab of Claude Tag's **Slack** page in claude.ai.

While the mode is off, it refuses nothing, so other manual edits go through as well until an owner switches it back on. The sequence is: turn it off, disconnect the workspace, turn it on again. The Claude Tag API is in beta for Claude Enterprise organizations only.